**We baked our private CA into the MCP tunnel proxy's image. I assumed a private CA always means `upstream.tls.ca_file`. Is that what our `https://` authorization server route needs in Claude Enterprise?**

Not in your case. A certificate authority (CA) that you added to the proxy's image is handled like a public one, with this setting:

```yaml
upstream:
  tls:
    include_system_cas: true
```

`upstream.tls.ca_file` is for any other private CA. It names a bundle that holds the CA and is mounted in the proxy's container. If a bundle is already in use, keep every CA that's in it, since all routes share the proxy settings.

Either setting goes under `gateway.config` in your chart values, or in `config/mcp-proxy.yaml` on Docker Compose.